**How do I get an external key config through Google Cloud, Anthropic managed?**

We reach Claude via Google Cloud in the Anthropic managed setup, and I can't work out the URL or what token to send for this organization call.

Call `claude.googleapis.com`, with your project in the path and the Get External Key route (a beta Claude API endpoint) appended after `claudeOrganization/invoke`. The Bearer token is a gcloud application-default access token:

```bash
curl https://claude.googleapis.com/v1/projects/$ANTHROPIC_GOOGLE_CLOUD_PROJECT/locations/global/claudeOrganization/invoke/v1/organizations/external_keys/$EXTERNAL_KEY_ID \
    -H 'anthropic-version: 2026-10-21' \
    -H "Authorization: Bearer $(gcloud auth application-default print-access-token)"
```

Fill in `ANTHROPIC_GOOGLE_CLOUD_PROJECT` and `EXTERNAL_KEY_ID`; the location segment is `global`. You receive a `BetaExternalKey`, the CMEK external key config belonging to your organization.